The ip-legal `cold-start-interview` skill in anthropics/claude-for-legal gives Claude an explanation to offer if a user pushes back on the time the setup interview takes. Every command in the plugin reads from the configuration the interview writes, so a generic configuration yields generic output. The skill says that giving the plugin the practice's real approval chain, real cease-and-desist trigger and real brand watch list makes the difference between "a legal AI tool" and "a tool that works the way you work."